During a design review at a wealth management firm, an IT administrator raises two questions about planned AI agents. Could an agent working on one client's account cross paths with an agent working on another's? And will she have to maintain a second list of permissions by hand?

Anthropic's financial services guide to building autonomous AI agents answers both in its description of Amazon Bedrock AgentCore, which provides services and tools for deploying agents in production. According to the guide, complete session isolation ensures that agents handling different clients' data never intersect. For the second question, the guide says AgentCore integrates with existing identity providers, which enables automated permission management aligned with institutional access controls. The firm's current identity provider can therefore be integrated, with permissions managed automatically in line with the access controls already in place.